**Are zero data retention and HIPAA treated the same way for Claude's interleaved thinking?**

Both carry the status Eligible, but only one has a qualifier attached. Interleaved thinking is the reasoning that Claude does between tool calls, and its data-handling status breaks down like this:

* HIPAA: Eligible.
* Zero data retention: Eligible, with restrictions that apply to Covered Models.

The endpoint that these statuses cover is `/v1/messages`, the Messages API. No other endpoint is named as applicable. The practical difference between the two items is the Covered Models restriction, which is stated for zero data retention and not for HIPAA, so the model you pick matters for the zero data retention answer.